**Q: I've used Claude for Government in my browser for months and my bookmark doesn't get me into the chat anymore. Is the site down? And are my old conversations gone?**

It isn't a temporary outage. Claude for Government Web, the web app, is retired, and users can't open it anymore. Your agency now uses Claude in the Claude Desktop app connected to Claude for Government.

The retirement didn't remove your way to get your old work. The Claude for Government Web import is still available, and it copies your own conversations and projects from the web app into Claude Desktop. Anthropic keeps the web app's conversations, projects, and files so that users can import them. You run the import yourself, once your Claude Desktop is up to date.